# What an MCP App is and what it can do in Claude

An MCP App is interactive UI that a developer's MCP server renders inside a Claude conversation. An interactive chart and an interactive map are typical cases. The developer writes the app with the MCP Apps SDK, as part of their own MCP server.

Six capabilities extend an MCP App in Claude, and several carry conditions.

**Side panel and full screen.** When an app needs more room than the conversation offers, it can appear beside the conversation or fill the screen. Not every organization has the side panel.

**Entry points.** People can open the app from the **Artifacts** page in Claude without asking Claude for it, and they can pin it to the sidebar. Entry points depend on organization access and on a connector backed by a remote server. A directory connector also needs a Verified listing.

**App tools.** These are tools registered in the app's UI that let Claude change what the app displays, for example an on-screen list or the selected rows. They need a remote server, and some organizations don't have them.

**Messages.** The app can send Claude a message, as when a button click asks Claude for a plan.

**Embedded websites.** The app can load the developer's own site, such as a product editor or dashboard, in an `<iframe>`. A remote server is required. A directory connector needs a Verified listing, and embedded websites in custom connectors aren't available in every organization.

**Downloads.** The app can save a file to the user's device.